A weather-briefing service for sailors validates its configuration at startup, and the developer wants an allowlist so that nobody enables refusal handoffs on a model that lacks them. Handoffs come from Resumable Messages, which is in beta (header `resumption-2026-10-08`) and lets another model possibly take over a refused turn. Its refusal and fallback handling supports 14 models:

- Fable: claude-fable-5-2, claude-fable-5-1, claude-fable-5
- Mythos: claude-mythos-5-2, claude-mythos-5-1, claude-mythos-5
- Opus: claude-opus-5-6, claude-opus-5-5, claude-opus-5, claude-opus-4-8
- Sonnet: claude-sonnet-5-6, claude-sonnet-5-5, claude-sonnet-5
- Haiku: claude-haiku-5-5

The retry target needs its own check. After a refusal of type `available_on_other_model`, the `model` on the retry must be one that a fallback credit retry allows, and the request must leave `fallbacks` out and go out within 5 minutes.